Suppose your application rejects the path `/memories/../../secrets.env` that arrived in a memory tool command on the Claude API. Claude needs to hear about the refusal, but the conversation should never reveal where your files are really stored. The error therefore quotes just the path from Claude's command and leaves out the actual location on disk or in your storage. It travels back in a `tool_result` block, the reply to Claude's tool request, marked as a failure by setting `is_error` to true.